**Which Litigation Legal skill drafts part of a brief?**

Use `/brief-section-drafter`. This skill, part of the Litigation Legal plugin suggested for legal research work in Claude Cowork, drafts a section of a brief in your house style and keeps it consistent with the case theory. Every fact is cited, every case is checked, and every argument is tied to the theory. As one of the plugin's drafting skills, it also tags each citation with the research source it came from and marks anything based on model knowledge alone as `[verify]`, which you should confirm before relying on the draft.